**I'm new to Claude Code and just wrote my first custom subagent. How does Claude know when to hand work to it? Do I have to ask every time?**

You don't have to ask each time, because delegation happens automatically. Claude weighs three things when deciding whether to pass a task to a subagent, which is a specialized assistant with its own context window: how you described the task in your request, the `description` field in each subagent's configuration, and the current context.

The `description` is the part you write into the subagent itself, so make it clear. If you'd like Claude to delegate to the subagent proactively, add a phrase such as "use proactively" to that field. The wording encourages proactive delegation.